A city-planning consultancy has Claude review permit applications one district at a time. Finishing a district is the obvious point to shrink the history, and the developer wants the code to choose that point.

Compaction on demand does this in the tool runner, the beta Claude API SDK helper that loops through tool calls. Calling its helper makes the runner compact before its next turn. The name follows each language's style:

- Python: `compact_before_next_turn()`
- Ruby: `compact_before_next_turn`
- TypeScript, Java, PHP: `compactBeforeNextTurn()`
- C#, Go: `CompactBeforeNextTurn()`

The call needs a beta header. It is also unavailable while the runner's `context_management` holds a `compact_20260112` entry, the setting for automatic compaction at a token threshold, so the consultancy's runner must leave that entry out.